**Review comments on a team runbook for Claude Code's `/steward`**

The draft explains how to get a watch, Claude's ongoing work on a pull request, running. Four lines need changes.

> "To add a review bot, type `/steward +` and its username."

That fits only some hosts. GitHub takes the username without `[bot]`, and GitLab takes the username of a project member or GitLab Duo. bitbucket.org takes the display name stripped of spaces and punctuation, and in a public repository the bot must be a default reviewer. Bitbucket Data Center takes the name ending its profile's web address. Azure DevOps takes the sign-in email address or account ID.

> "On `Claude Code found no open`, open a merge request."

The branch needs exactly one open request, opened by the saved token's account and not from a fork. If it goes into another branch, type `/ship stop`, then `/steward origin/<branch>`. Otherwise, open one into the branch the message names, or close the extras.

> "On `this session runs in the background`, retry."

Instead, open a new terminal in the checkout holding the branch, run `claude`, and type `/steward` there.

> "On a message about an entry `on your PATH`, fix your shell profile."

Say how: remove the entry or write it as a full path, in the shell's profile or Windows environment variables, and in any `env` block of Claude Code settings that sets `PATH`. Native Windows users also remove the line adding the entry, such as `./node_modules/.bin`, from any hook, `~/.bashrc`, or `~/.bash_profile`. Then quit Claude Code, start it from a new terminal, and type `/steward`.